An administrator named Folasade has a script that consults an internal service before anyone changes models. One day the service hangs and nobody can switch. Another day the script crashes with exit code 1 and the switch goes through. The two results look inconsistent to her.

Both follow the rules for Claude Code's `PreModelSwitch` hook (v2.1.251 or later), which runs before a requested model switch. A hook that fails to respond before its timeout blocks the switch, and this event's default timeout is 30 seconds. An exit code other than 0 or 2 with no valid JSON output is a non-blocking error, so the switch goes ahead, except for hooks whose failure blocks it.

To refuse when something breaks, her script should exit 2 explicitly:

```bash
TO_MODEL=$(jq -er '.to_model // ""') || { echo "Blocked: can't read hook input" >&2; exit 2; }
```